**Only getting 20 plugin versions back. How do I get more per call?**

Twenty is the default page size for List Plugin Versions in Anthropic's Plugins API, which serves Claude Enterprise organizations without HIPAA readiness enabled. Set the optional `limit` query parameter to change how many items each page holds. It accepts any number from 1 to 1000. For example, this asks for 100 versions:

```bash
curl "https://api.anthropic.com/v1/organizations/plugins/$PLUGIN_ID/versions?limit=100" \
    -H 'anthropic-version: 2026-10-21' \
    -H "Authorization: Bearer $ANTHROPIC_API_KEY"
```

The `limit` value controls a single page. If a Plugin has more versions than fit on it, pass the response's `next_page` token as `page` in the following request.